**Q: I've read about lots of ways to improve an agent that uses tools with the Messages API, and honestly I'm overwhelmed. Is there a fixed order I'm supposed to apply them in?**

Let your own code decide. Start with the problem that bothers you or your users most, and apply the fix that suits that problem.

- Wrong tool calls: describe when to call each tool and when not to, test with an eval, and turn on strict tool use.
- Long or silent waits: run independent tool calls in parallel, and stream so users see which tool Claude chose.
- High cost: measure the input tokens in each request, cache tool definitions, and use programmatic tool calling.

For a symptom outside these, Anthropic's Troubleshooting tool use page lists each symptom with its likely cause and fix.